Partner access granted on Skilljar through an allowlisted company email domain doesn't switch on automatically in Claude Academy, Anthropic's learning site. Companies in Anthropic's partner program continue their training where they did before, on the partner site at anthropic-partners.skilljar.com. The shutdown of the general course site, anthropic.skilljar.com, leaves that partner site untouched.